# Taking an encrypted database copy on Kubernetes

A travel-booking company hosts its itinerary agents on self-hosted Claude Managed Agents in a Kubernetes cluster. The servers are stopped for an upgrade to 0.20.0, and the on-call developer wants a safety copy before the schema changes permanently.

On Kubernetes, the backup runs `pg_dump` against the database and pipes the output straight into the `age` encryption tool, because a dump holds session history in plain text:

```bash
set -o pipefail
PGSSLMODE=require pg_dump -d '<connection-string>' -Fc \
 | age -r "$(cat cma-backup.agepub)" -o cma_server-<old-version>.dump.age
```

The developer replaces `<old-version>` with the number of the release being left behind and `<connection-string>` with the database connection string, without its password. The public key file `cma-backup.agepub` must be in the current directory. `pg_dump` should match the database server's major version (16 or later), or a restore can fail. `age` should be version 1.4.0 or later.